**We already collect OpenTelemetry traces in our C# service. How do I make calls through Anthropic.Bedrock show up in them?**

Register the SDK's source with your tracer provider. Native support for OpenTelemetry tracing came to the Anthropic C# SDK's Anthropic.Bedrock package in version 0.14.0, released on 2026-10-14, so you need that version or a later one. To receive the SDK's spans (the individual timed operations that make up a trace), add this source name to the tracer provider:

```
com.anthropic.sdk.csharp*
```

Type the name exactly as shown, with the trailing asterisk. If no SDK spans appear, check two things first: that the source was added, and that tracing was not disabled through `OpenTelemetry = false` on the client or `ANTHROPIC_OPEN_TELEMETRY=false`.